**Q: New to email marketing here. What kinds of automated emails can the WiX Stores Sales & CRO - Automations.app plugin for Claude help me plan for my shop?**

The relevant skill is `wix-stores-email-automations`. As the Claude marketplace listing describes it, the skill plans permission-based Wix Stores flows tied to a storefront URL, and it names four kinds:

- welcome
- abandoned-cart recovery
- post-purchase
- win-back

The listing says to use it for Wix Automations triggers, delays and exits, which govern when a flow starts, how long it waits and when it ends. It is also meant for duplicate-flow QA (quality assurance), meaning a check for flows that duplicate one another.